Owen tracks tool usage at a marketing agency. His monthly chart shows chat and Cowork both dropping while an unfamiliar line climbs, although nobody reports using Claude less.

The new line is `chat_cowork_unified`, a `product` value on the Claude API's beta endpoint `GET /v1/organizations/analytics/usage` (Get Token Usage By Dimension, for `read:analytics` or Admin API keys). It stands for Chat and Cowork unified, meaning Cowork's features inside claude.ai chat. When a member has it turned on, that member's chat and Cowork usage is reported under `chat_cowork_unified` instead of `chat` or `cowork`. For a comparable trend, Owen should look at all three values from a `group_by[]=product` request together.

To isolate it, he can send `products[]=chat_cowork_unified`, but that value is accepted as a filter only where Chat and Cowork unified is available.